**Client operations in the self-hosted Files API**

The Files API (preview) on a self-hosted Claude Managed Agents server supports four client operations on uploads: uploading a file, listing files, reading a file's metadata, and deleting a file. Downloading an upload is not supported. To put an uploaded file in front of the model, a message uses it in an `image` or `document` block, and the server then includes that file in the session's model requests.